**I figured that for a self-hosted Claude Managed Agents rollback I only need to drop the MCP server's hostname from `CMA_MCP__ALLOWED_HOSTNAMES`. Right?**

That covers only part of it. When you roll back a server that uses workload authorization grants (beta), two kinds of host have to stay out: the host of each `wag` credential, which is the vault credential that points at a grant-protected MCP server, and the host of each authorization server.

There are also two places to clean. Besides `CMA_MCP__ALLOWED_HOSTNAMES`, the old release's `mcp` lists must leave those hosts out. For a credential whose `mcp_server_url` is `https://mcp.example.com/tickets`, remove `mcp.example.com` from both places, along with the host of the authorization server that protects it.